**`--load-open-loop` (MCP Inspector CLI)**

`--load-open-loop` changes how the MCP Inspector treats the call rate in a load test: the grid of scheduled start times, or slots, stays in force as the arrival schedule. By default `--load-rate` is closed-loop and drops any slot that no worker is free to take, so a server too slow for the rate receives fewer requests and shows better latency than its users would see. The flag needs either `--load-rate` or `--load-step-by rate`. With the latter, every stage runs open loop.